Text typed into the Claude Academy search box travels to Google Cloud, an Anthropic service provider, whenever the line "Search finds the most relevant pages for what you're looking for" is displayed beneath the box. It is transmitted during typing and serves to rank the pages. Recent queries are kept in the search service's memory to speed up repeats, but Anthropic neither logs them nor stores them in a database. That line is the sign that Academy is matching by meaning, known as semantic search.